**Which Python SDK release added Organization API endpoints and the `updates` display mode**

Support for calling Organization API endpoints from the Anthropic Python SDK, the beta thinking display mode named `updates`, and a set of previously missing `anthropic-beta` values all arrived together. They shipped six days after the 1.0.0 release, on 2026-08-26, in version 1.1.0. At that release, `updates` was a beta feature.